Authenticating, stating a version and naming a beta each take one header in the example request for a Claude Tag Bundle's Plugins. The API key travels as `Authorization: Bearer $ANTHROPIC_API_KEY`, and the version is sent as `anthropic-version: 2026-10-21`. The beta is named with `anthropic-beta: experimental-claude-tag-2026-10-21`, which carries the same date as the version. These values go with `GET /v1/organizations/claude_tag/bundles/{bundle_id}/plugins`, the Claude API's beta Get Bundle Plugins endpoint.